Workload setup for zero data retention (ZDR) traffic separation differs by platform. On the Claude API, a workload needs a credential for every workspace it uses, for example a service account's federated token. On Claude Platform on AWS and Claude Models on Google Cloud (Anthropic managed), each request names its workspace instead. A workload that serves more than one customer group chooses the workspace per request from your eligibility results. After it changes workspaces, it can't reach some resources from the old one, so check which resources are scoped to a workspace.